**Our app removes Claude's thinking before resending history, and half our samples are opening messages. The preserved-thinking test passed. Makes sense?**

It passed because nothing was tested. Preserved thinking on the Claude API (Claude Mythos 5.2, Sonnet 5.5+, Claude Haiku 5.5 and others) verifies `thinking` blocks that you send back, matching each `signature` against the conversation before it. Both of your cases send none. The first request of a conversation has no earlier assistant turn, so by definition it replays no thinking. A harness that strips thinking before sending removes the very blocks the check examines. Neither kind of request can show a break, whatever else happens to the history. Count the replayed blocks in your slice before reading its score.